**How to map Security posture attestation activities to SIEM columns**

Changes to attestations on the Security posture page reach a security information and event management (SIEM) system by way of the Compliance API Activity Feed. An attestation is the organization's recorded value for a security control.

1. **Check the key.** The collector needs a Compliance Access Key that covers the organization and carries `read:compliance_activities` or `read:org_audit`.

2. **Add five text columns.** Beyond the standard Activity object, `org_security_control_attestation_updated` contributes `control`, `action`, `status`, `previous_status` and `review_date`, all of them strings.

3. **Store `control` untouched.** It identifies the security control that the attestation applies to, such as `oauth_conditional_access` or `directory_sync_enabled`. Keep it as an opaque string, and derive nothing from its parts.

4. **Avoid closed enumerations.** A column that accepts only the known values would reject new ones. Any unlisted value of `control`, `action` or another field should be passed through as received.

5. **Normalize empties.** A key that is missing and a key set to `null` map to the same empty cell. Fields that the mapping does not expect are ignored and must not fail the import.

6. **Record who acted.** The `actor` is a `user_actor` when a person made the change and a `system_actor` when the change was automatic, as with `lapsed`.

7. **Label the timestamp carefully.** For a person's change, `created_at` is when the change was made. For an automatic change, it is when the change was recorded, which can be later than the change itself. A dashboard that titles this column "time of change" would be misleading for `system_actor` rows.